# Design Note: A Per-Thread Panel for Managed Agents Sessions

**Goal.** Show timing and consumption for each thread of a Managed Agents session, using the beta Claude API endpoint Get Session Thread (`GET /v1/sessions/{session_id}/threads/{thread_id}`).

**Layout.** A thread is an execution thread within a session. Since every session contains one primary thread and zero or more child threads, the panel always has at least one row and must be able to grow.

**Available data.** The example 200 response has these top-level fields: `id`, `agent`, `archived_at`, `created_at`, `parent_thread_id`, `session_id`, `stats`, `status`, `type`, `updated_at`, `usage` and `workflow_run_id`. Each row is keyed by `id` and shows `status`. The numeric columns come from `stats` and `usage`.

**Timing columns.** The `stats` object holds three measurements: `active_seconds`, `duration_seconds` and `startup_seconds`.

**Consumption columns.**

| Column group | Fields under `usage` |
|---|---|
| Tokens | `input_tokens`, `output_tokens`, `cache_read_input_tokens` |
| Cache creation | `cache_creation.ephemeral_1h_input_tokens`, `cache_creation.ephemeral_5m_input_tokens` |
| Cost | `list_cost.amount`, `list_cost.currency` |
| Server tools | `server_tool_use.web_fetch_requests`, `server_tool_use.web_search_requests` |
| Time | `active_seconds` |

**Parsing decisions.** The name `active_seconds` appears in both `stats` and `usage`, so the panel stores each value under its full path and never under the bare name. In the example, `list_cost.amount` is the string `"2500"` with `currency` set to `"USD"`, while the token, time and request counts are JSON numbers. The data model keeps `amount` as a string and stores the currency next to it.